A job too big to treat as one task can be divided among several agents, each set up with a model, prompt, and tools of its own. In Claude Managed Agents these agents are called specialists, and a lead agent does the dividing: it splits the job into pieces and assigns each one to a specialist. Anthropic calls this arrangement multiagent orchestration and announced its public beta on May 6, 2026.